**Q: SAE report form contents, per Anthropic's clinical trial protocol skill?**

The skill's form for a serious adverse event (SAE) opens with participant information: study ID, initials, age and sex. It then records the event term, start and stop dates and outcome, and states which seriousness criterion was met, such as death, life-threatening or hospitalization.

The classification items are the CTCAE (Common Terminology Criteria for Adverse Events) severity grade, the relationship to the intervention, and expectedness, meaning expected or unexpected. The form also covers the action taken with the intervention (held, reduced, discontinued or none) and any concomitant medications and procedures. Its last item is an investigator narrative describing the event, its clinical course and its outcome.